The `auto` permission policy in Claude Managed Agents (beta) can accept a tool result as evidence that a condition from your `user.message` event has been met. Tool results are not treated as your intent, but they can still serve as that evidence. A false result can therefore lead the server to allow the conditioned call, which makes a written condition an unreliable safeguard. A tool whose calls need a person's review should be set to `always_ask`.